**Troubleshooting: a script fails to use the token from `ant auth print-credentials`**

These entries apply to scripts that call the Claude API with an OAuth token exported from the `ant` CLI. A profile is the stored login from which `ant` issues that token.

*The Python script started from the shell doesn't see the token.* The `--env` output consists of plain `KEY=value` lines without `export`, so evaluating it alone does not pass the values to child processes. Wrap the `eval` in `set -a`, which auto-exports:

```sh
set -a; eval "$(ant auth print-credentials --env)"; set +a
python my_script.py
```

This sets `ANTHROPIC_AUTH_TOKEN`, which the SDK picks up, plus `ANTHROPIC_BASE_URL` when the profile has one.

*The script authenticates with an API key although the token was exported.* When `ANTHROPIC_API_KEY` and `ANTHROPIC_AUTH_TOKEN` are both present, the key takes precedence. Run `unset ANTHROPIC_API_KEY` before the `eval` line.

*The script works at first and fails authentication later.* The token is short-lived, and nothing refreshes it once it sits in an environment variable. A long-running script has to run `print-credentials` again before expiry. That command refreshes the token itself when needed.

*curl returns an empty response or an HTTP/2 protocol error.* Check whether the `Authorization` header was built from `ant auth print-credentials` with no flags. That form prints the full credentials JSON. Add `--access-token` to get the bare token. A set `ANTHROPIC_API_KEY` does not alter what this flag prints, because it reads the named or active profile every time.

*A raw HTTP call answers 401.* Try adding `anthropic-beta: oauth-2025-04-20`. The Python and TypeScript SDKs attach it for OAuth and federation tokens, while the documented curl call to `/v1/messages` omits it.